**How do I let Claude in Chrome work in two tabs at once?**

*Calendar in one tab, Salesforce in another. How does Claude see both?*

Drag both tabs into Claude's tab group. In Claude in Chrome, the tab group highlights which tabs Claude can access, so you can tell at a glance what it has to work with. Once Google Calendar and Salesforce are both inside it, Claude can read calendar attendees and look up Salesforce contacts simultaneously, with no tab switching. This is the setup to use for cross-app workflows like logging sales calls to a CRM. Log into both sites in Chrome beforehand, because Claude relies on your existing sessions.